**Q: Our team runs on GoHighLevel. Is there anything in the Claude marketplace that hooks it up to Claude?**

Yes. MakeBox for GoHighLevel is a plugin listed in the Claude marketplace that connects the GoHighLevel CRM (customer relationship management system) to Claude. According to its listing, it lets you work with contacts, conversations, SMS, appointments, pipelines and supported workflows. The work goes through MakeBox MCP, an MCP (Model Context Protocol) connection to GoHighLevel. Note the word "supported" before workflows: the listing promises access to supported workflows rather than to every workflow. The plugin bundles a connector named Makebox Ghl, several skills for specific areas such as calendars, sales and commerce, and makebox-crm-operator for investigating or operating an authorized location.